**Greenfield project here. Should I design our cost and reliability strategy around Claude API service tiers?**

Be cautious, because Anthropic marks service tiers on the Claude API as a legacy feature. Their purpose is to let an application balance three things against its own needs: availability, performance and predictable costs. The tiers are Standard (the default for all requests), Batch (for asynchronous work that can wait) and Priority Tier (requests served ahead of others). For a new project, the practical limit is Priority Tier. Its capacity commitments are no longer sold, and only organizations that already hold one can use it, until their contract end date. A team that needs guaranteed capacity today should contact Anthropic sales at https://claude.com/contact-sales.